# Sequence: the middle steps of Intake & Assessment

The Prior Authorization Review skill (anthropics/healthcare repository) runs its Intake & Assessment subskill as an ordered flow. After the request is collected and the provider, diagnosis codes and coverage policy have been checked, these steps follow.

**Step 2b, procedure codes.** The user sees "Validating procedure codes via CMS Fee Schedule..." Each CPT/HCPCS procedure code is sent through WebFetch to `https://www.cms.gov/medicare/physician-fee-schedule/search?Y=0&T=4&P=0&L={code}`, the CMS Physician Fee Schedule search. What gets stored is the code's validity and current activity, a brief description of the procedure or service, and a status of active, inactive or deprecated.

**Step 3, clinical extraction.** Claude is told to sort the documentation under seven headings: chief complaint; diagnoses with severity; dated labs, imaging and exam findings; prior treatments with dates and outcomes; severity indicators such as symptoms, functional limitations and progression; medical history with comorbidities; and the provider's reasoning and justification.

**Step 4, policy detail.** Provided a Medicare policy (an LCD or NCD) was found earlier, `cms_lcd_details(lcd_id="[LCD_ID]", include_codes=True)` supplies its criteria, covered diagnoses, documentation requirements and exclusions.

**Step 5, assessment.** The clinical data is weighed against each criterion, and a recommendation is produced.

**Step 5b, the written record.** A detailed Markdown audit justification, meant for people doing regulatory compliance and review, is written to `outputs/audit_justification.md`. It ends with a footer giving a timestamp and system version, and the user is then shown "Audit justification document created - outputs/audit_justification.md".